**Leadership briefing: the promotion policy in an AI-driven modernization**

*Basis:* Anthropic's article "How to prepare for AI-driven code modernization projects," dated September 23, 2026.

**What is being decided.** The promotion policy, Step 3 of the article's six steps, is a tiered review path, written down and agreed in advance, that sets how deep human review goes for a change. Agents produce changes far faster than a human team can review them diff by diff, and the policy lets the modernization finish on an acceptable timeline. The article advises working it out with the reviewers and fitting it into existing change management wherever possible.

**The tradeoff.** Speed trades against review depth. A project racing to a hard deadline, such as a runtime losing support, needs a faster policy, lighter human review, and an explicit agreement to accept more risk per change. With a longer timeline, deeper review and a slower cutover are affordable. Stakeholders will differ, so the position is worth locking in before work starts.

**Why leadership is involved.** Lighter review can cause real discomfort in a regulated environment. Individual approvers hesitate to sign off because they carry the risk of a bad change, while leadership carries the larger risk of an aging system. In the experience of Anthropic's forward deployed engineers, the directive is best issued from the top of the organization and agreed beforehand, so that responsibility for a bug reaching production is shared and is not pinned on whoever approved the change.

**What supports lighter review.** The certificate is the set of conditions every change must meet. A good check is whether reviewers and stakeholders would be comfortable merging on its evidence alone. When they see their own bar in it, the policy can be lighter.